**Anthropic TypeScript Vertex SDK 1.1.0**

Version 1.1.0 of the Anthropic TypeScript Vertex SDK, Anthropic's TypeScript package for Google Vertex, shipped on 2026-10-22. Its single feature was an API addition: support for message threads. The release came one day after version 1.0.0 (2026-10-21), which had added support for API version 2026-10-21 as a breaking change.